**Counting blocks for prompt caching on the Claude API: one assistant turn contained 25 `tool_use` blocks in a row and I answered with 25 `tool_result` blocks. By my math that's 50 positions, so the cache entry from the last request is lost, right?**

Your math is too pessimistic. The lookback window, in which the system searches backward from a `cache_control` breakpoint for an earlier entry, is 20 positions. On the Claude API, though, consecutive `tool_use` blocks are counted together as one position, and consecutive `tool_result` blocks likewise count as one. Those 50 blocks use two positions. A turn full of parallel tool calls therefore doesn't, by itself, push the previous request's entry out of the window. Other blocks added in that turn still count toward the 20.